**Does Quran.ai have any kind of reader for the text?**

It does. The Quran.ai plugin, listed in the Claude marketplace, includes what its listing calls "an interactive AI-powered Mushaf reader". Mushaf is the word for the written copy of the Quran, so this is a reader for the Quran's text. The listing names the reader alongside the plugin's other features: responses grounded in verified Arabic Quran text, translations, authentic tafsir (commentary) and language analysis, with every source cited and referenced ayahs (verses) linked. It describes quran.ai as the official quran.com AI study companion from Quran Foundation (quran.org).